A technology analyst preparing a briefing wants evidence that one person can really move a large codebase to a new language with AI help, and how often that has happened rather than as a single showpiece.

Anthropic's article "How Anthropic runs large-scale code migrations with Claude Code," dated July 16, 2026, gives a count. According to Anthropic, individual developers at the company had migrated 10 code packages in the month before publication. The packages ranged from tens of thousands to hundreds of thousands of lines of code. The developers did the work with Claude Fable 5, Claude Opus 4.8, and dynamic workflows. The analyst can cite the figure as Anthropic's own report on its internal projects, and can note that the article notes such migrations were multi-year endeavors until recently.